**Q: Our org uses Claude Code through the Claude Console. I thought per-user numbers came from the Enterprise Analytics API. Is that what we should call?**

For a Claude Console (API) setup, the API to use is the Claude Code Analytics API. The Enterprise Analytics API is the option for Enterprise plans. Console organizations get per-user reporting from either the Console dashboard or the Claude Code Analytics API.

The other controls live in the Console as well. You see Claude Code spend on the Console Cost page, and you cap it with organization and workspace spend limits. With this setup, usage is billed per token to your organization.